**Q: I typed the result of running my deployment as `BetaManagedAgentsDeployment`, same as when I pause it. Does `run` in the Rust SDK follow that pattern?**

It does not. In the Anthropic Rust SDK, the beta method `run` on `client.beta().deployments()` returns a `BetaManagedAgentsDeploymentRun`, the type for a deployment run, and not the Managed Agents deployment itself.

```rust
// params is a DeploymentRunParams
client.beta().deployments().run(params).await
```

The call sends `POST /v1/deployments/{deployment_id}/run`. By contrast, `create`, `retrieve`, `update`, `archive`, `pause` and `unpause` on the same accessor all return `BetaManagedAgentsDeployment`. Change the type in your code to `BetaManagedAgentsDeploymentRun`.